When Claude issues a group of parallel tool calls that mixes an Anthropic-run tool such as `web_fetch` with a tool the application runs itself such as `get_weather`, the developer can't count on the usual direct result. A Claude API application ordinarily receives output from Anthropic-run tools without handling execution, and this mixed group is the exception to that behavior of server tools.